**Changelog for the Claude API? I'm swapping models next sprint and want to know what was updated on the API side.**

Read the Claude Platform release notes. That is where API updates are recorded, and it is the resource that the Claude migration guides page recommends reviewing for that purpose when you move to a newer model. Keep it separate in your head from two neighbors with different jobs: the API overview gives detailed specifications, and the Models overview gives performance comparisons. For next sprint, pair the release notes with the migration guide for your target model, such as the "Claude Sonnet 5.6 migration guide" if Claude Sonnet 5.6 is where you are headed.